University policies are a source of guidance for people using Claude for Education, Anthropic's commercial product for university partnerships. An organization may have its own internal policies regarding usage of the product. Users with a Claude for Education account should refer to their university's policies for guidance on how to use it.